**`tools` and `type` `"custom"`: where a custom tool is declared**

`tools` is the top-level Messages API request parameter that holds custom tool definitions, and Claude's calls to those tools show up in the response as `tool_use` blocks. `"custom"` is the `type` that marks such a tool in Managed Agents, where the declaration is made on the agent. There the calls reach the application as `agent.custom_tool_use` events. A Messages API definition looks like this:

```json
{
  "name": "get_weather",
  "description": "Get the current weather in a given location",
  "input_schema": {
    "type": "object",
    "properties": { "location": { "type": "string" } },
    "required": ["location"]
  }
}
```